**Q: Am I remembering correctly that Anthropic's frontend prompt for Claude prefers one good page-load animation over lots of little effects everywhere?**

Yes. The `<frontend_aesthetics>` prompt in Anthropic's article "Improving frontend design through Skills" (November 12, 2025) says to concentrate on high-impact moments, because a single well-orchestrated page load with staggered reveals, done with `animation-delay`, delights more than scattered micro-interactions. Animations for effects and micro-interactions are still requested. For HTML the priority is CSS-only solutions, and for React the prompt names the Motion library, when it is available.

```
- Motion: Use animations for effects and micro-interactions. Prioritize CSS-only solutions for HTML. Use Motion library for React when available. Focus on high-impact moments: one well-orchestrated page load with staggered reveals (animation-delay) creates more delight than scattered micro-interactions.
```